**I pull per-project costs with our parent organization's key, and the whole request fails because of one child org. Can I skip it?**

Yes. In the Claude Platform Usage and Cost Analytics API (project reporting is in beta, header `analytics-usage-cost-2026-08-24`), a parent organization's key reports across child organizations. Grouping by `claude_project_id` and filtering by `claude_project_ids` (`claude_project_ids[]` in curl) work only when every organization that the request reads has access to project tags. If any organization lacks that access, you get a `400` error.

Leave that organization out by listing all the others in `organization_ids`. The parameter is `organization_ids[]` in curl, `organizationIds` in Java, `organizationIDs` in PHP, `OrganizationIds` in C#, and `OrganizationIDs` in Go.